Human analysts might examine only the alerts above a severity threshold, whereas a well-scoped triage agent can look into all of them, according to Anthropic. For each alert the agent returns a structured disposition, which a person accepts, rejects or escalates. Three choices make this work: the model gets only a minimal tool set of query, think and report, it picks its own investigation strategy, and its output is measured against operational metrics. Anthropic's "Preparing your security program for AI-accelerated offense" calls the result first-pass triage at 100% coverage.